**Implementation checklist: three branches your agent loop needs for async tools**

After your application answers a slow tool call on the Claude Messages API with a running result (a `tool_result` block whose `status` is `"running"`), Claude's next response isn't fixed. It takes one of three forms, and a loop that handles only one of them is incomplete.

**Branch 1: the response calls `wait`.** Claude uses the wait tool when it has nothing more to do or say before the result comes in.

- Send nothing yet. Keep the `wait` call unanswered while the slow tool runs. No request is open during this time, and the API holds no connection.
- When the tool finishes, add two results to `messages`, one that answers `wait` and one that gives the original call its outcome.

```json
{ "role": "user", "content": [
  { "type": "tool_result", "tool_use_id": "toolu_02", "content": "A result arrived." },
  { "type": "tool_result", "tool_use_id": "toolu_01", "content": "Build succeeded." }
] }
```

Here `toolu_02` is the `wait` call and `toolu_01` is the build.

**Branch 2: the response calls other tools.** Claude has further work to do.

- Run those tools and return their results as you always would.
- Once the slow tool is done, include its result in whichever message you send next.

**Branch 3: the response is text with no tool call.** Claude had something to tell the user and ended its turn.

- Treat this as expected behavior, not as an error and not as the end of the task.
- When the slow tool completes, send its result in a new `user` message.